**Configuring, starting and watching a Claude Managed Agents session**

The July 22, 2026 update to Claude Managed Agents touched four points in the life of an agent: its definition, its updates, the start of a session, and the live view of its output.

An agent's model configuration lives in a `model` object. That object accepts an `effort` level, so a developer who wants to choose the effort for an agent passes `effort` inside `model` when creating the agent.

Updating an agent involves a choice about concurrency. The `version` field on an update is optional. A caller that supplies it gets optimistic concurrency, which means the API compares the supplied version with the agent's current one and answers a mismatch with a 409 error. A caller that leaves `version` out has the update applied unconditionally.

Sessions are created with `POST /v1/sessions`. The request can carry `initial_events`, a list of up to 50 events of the types `user.message` and `user.define_outcome`. When the list contains at least one event, the agent loop starts within that same call, and the separate send-events request is no longer needed to get work going.

Once the session is running, event deltas let a client preview text while the model is still generating it. The session-level stream offers them through the `event_deltas[]` query parameter, and the thread stream accepts the same parameter:

```
GET /v1/sessions/{session_id}/threads/{thread_id}/stream
```

Reading a subagent's thread this way shows that subagent's text as it is produced. Each connection previews only the thread it is reading, so a stream opened on one thread carries no previews from the other threads of the session.